Lowering the send rate is the right adjustment when Claude structured outputs traffic is prone to 429 or 529 schema compilation errors despite using a single JSON output schema. Platform is one cause of that tendency: Claude Models on Google Cloud (Google managed) and Amazon Bedrock. An organization setting is another: HIPAA readiness being enabled. The third comes from the workspace, when it has a customer-managed encryption key. Requests under any of these conditions see the compilation errors more readily.